Cost stayed level even though the behavior moved just as forecast. This outcome was measured in a cost-reduction search on a Claude-powered app, and the explanation lay in the edit itself: the tokens it contributed to each request used up what the new behavior saved. The edit was a standing directive of 650 characters. Prompt edits should be charged for their own tokens, at the cache-adjusted price, before being counted as savings.